Months ago Diego switched off a helper plugin called `lint-core` for himself only, in his local Claude Code settings. Today he tries to turn on `review-kit`, which needs that helper, at project scope. The command fails even though both plugins are installed.

The shell command `claude plugin enable` also enables the dependencies a plugin declares, but it fails when a dependency is set to `false` at a scope with higher precedence than the target scope. A scope is the settings file being written (`user`, `project`, or `local`), and Diego's local `false` outranks the project scope he targeted.

There are two fixes. He can enable the dependency at the scope that turns it off and retry, or he can pass `--scope` to write at that scope:

```bash
# Option 1
claude plugin enable lint-core --scope local
claude plugin enable review-kit --scope project

# Option 2
claude plugin enable review-kit --scope local
```